**Worked example: four situations around `diagnose_device`**

In variant v1 of the support-desk "as-tool" example run in anthropics/single-agent-loop-kit, the router calls the `diagnostics` subagent through a tool named `diagnose_device`. The cases below follow what the prompt and code specify for a device question.

1. **The customer gives no serial number.** One paragraph added to `app/prompts/router.md` tells the router to call the tool and to ask for a missing serial number. The same edit took diagnostics off the router's specialist list.

2. **The call goes through and the result fits.** The function `run_subagent_as_tool`, in `app/subagents.py`, starts the subagent in a fresh context. Its instructions are its own prompt together with `prompts/subagent_response.md`. The function then compares what comes back with `app/subagent_response.schema.json`, the schema for a subagent's response.

3. **The subagent answers, but the answer does not fit the schema.** The result is not thrown away. `run_subagent_as_tool` passes it on, marked low confidence, with a caveat attached.

4. **The subagent returns nothing.** An empty result is not passed on as low confidence. It counts as an error.

Cases 3 and 4 differ only in whether the subagent produced any content, and that difference decides between a flagged result and an error.

The v1 change came with a test file, `tests/test_diagnose_device.py`. It covers the tool's two failure paths and its happy path, and it does so with no model, so these paths are tested without a model call.